churn-signals.md is a reference file in the review-reputation skill of Anthropic's Small Business plugin, kept in the GitHub repository anthropics/knowledge-work-plugins under small-business/skills/review-reputation/reference/. Titled "Quiet customers and win-backs," it covers how to spot customers who have stopped buying and how to approach them again. Its opening premise is that most customers do not complain before they leave: "They just stop." From this it concludes that finding them is "a data job, not a sentiment job."